Diego teaches a weekend workshop on writing Claude Code plugins. For the session on configuration he wants finished files that attendees can open and adapt: one that consumes settings, one that produces them, and a starter to fill in.

The plugin-settings skill in the plugin-dev toolkit (anthropics/claude-plugins-official) covers the `.claude/plugin-name.local.md` pattern, and its `examples/` directory holds three working examples that match his list. The first, `read-settings-hook.sh`, is a hook that reads and uses settings, and the skill points to it as the complete working example of reading settings from a bash hook. The second, `create-settings-command.md`, is a command that creates a settings file. The third, `example-settings.md`, is a template settings file. Between them, the attendees see the settings file itself, how it gets written and how it gets read.